Fear of repercussions can be real for a survivor of sexual violence who seeks help, so the contact channel must be one they can trust completely. That reasoning sits behind the standard RAINN CTO William Bondurant described to Anthropic: anonymity, confidentiality and encryption on each channel RAINN builds. He said the underlying platform has to earn the same trust, and that Signal, WhatsApp and Telegram do so because neither employees nor bad actors can see what is sent.